A freelance consultant gets a one-line request from a retail client: make our Zoom app available to everyone. Before quoting the work, she needs to know what "everyone" means and who will do the installing.

The Zoom plugin for Claude, in Anthropic's `knowledge-work-plugins` GitHub repository, has a guide named "Enterprise App Deployment (Account-Wide Install / Approval)" that says to clarify two things upfront. The first is the kind of app: an internal app for a single account, or a public Marketplace app. The second is what the customer wants from the rollout, and the guide gives three options. An admin can pre-approve the app and users then install it, the app can be installed at the account level, or installs can be restricted to specific users or groups.

The consultant can put both questions in her reply to the client before any configuration begins.